Claude Tag, Anthropic's product for tagging Claude in Slack channels, lets anyone ask a data question in plain English once it is connected to the company's data, according to Anthropic's Claude Tag guide for startups. The person asking does not have to wait in the data team's queue. The guide presents this as a response to a situation at fast-growing startups: every function wants numbers, and the data team has to decide whose request comes first.